`uiState.set` sets or updates an entire UI state in the UI State and Components Specification for the email-agent demo (anthropics/claude-agent-sdk-demos repository). The TypeScript method takes the state ID, which uniquely identifies a stored state instance, and the complete data object. Actions and listeners pair it with `uiState.get` to manipulate the full state object.

```typescript
uiState.set<T>(stateId: string, data: T): Promise<void>
```